**What does the Claude API do with my schema when I set `strict: true` on a tool? Is it a separate validator from structured outputs?**

It uses the same machinery. Strict tool use, which you enable by setting `strict: true` on a tool definition, takes the tool's `input_schema` (the JSON Schema describing its parameters) and compiles it into a grammar. Structured outputs, the feature for getting validated JSON responses, runs through that same grammar pipeline.

The shared pipeline matters for data handling too. The rule that only the JSON schema is cached, for up to 24 hours since last use, covers structured outputs and strict tools alike. The practical result of strict mode is that Claude's tool inputs follow your schema, with type-safe parameters guaranteed when the stop reason is `tool_use`.